**Investment decisions and financial model assumptions**

Better investment decisions and better-informed financial model assumptions were the benefits Anthropic described for financial analysts in March 2025. In the company's account, analysts get there by assessing earnings reports, industry trends and current market data. The tool it proposed for this work was Claude paired with web search, the feature that lets Claude look up recent information on the internet.